A municipal planner is preparing a proposal for a new bus corridor. It needs a ridership summary, a cost comparison and a digest of resident comments, and she has been asking Claude about them one after another, then stitching the answers together herself.

Claude Cowork suits this project because it can coordinate parallel workstreams for complex projects. Cowork brings the agentic capabilities of Claude Code to a visual interface, so she can hand off the whole multi-step job without using a terminal. It is available in the Claude Desktop app on macOS, Windows and Linux (beta), on the paid plans: Pro, Max, Ultra, Team and Enterprise.

She signs in to Claude Desktop, selects "Cowork" in the message box and describes all three strands. If the box shows no "Chat" and "Cowork" options, she has the new Claude experience, where any conversation can do what Cowork does.